Used to reverse-proxy configs hundreds of lines long, a developer for a ballet company's costume inventory has blocked out an afternoon to write one so Claude can reach her private tools. The file she needs has four top-level keys.

For MCP tunnels, the Claude Platform research preview that connects Claude to a private MCP server, the quickstart's whole `config/mcp-proxy.yaml` is written like this on macOS or Linux:

```bash
cat > config/mcp-proxy.yaml <<EOF
listen_addr: ":8080"
tunnel_domain: ${TUNNEL_DOMAIN}
tls:
  cert_file: /data/tls.crt
  key_file: /data/tls.key
routes:
  echo: http://hello-mcp:9000
EOF
```

`tunnel_domain` holds the tunnel's domain from the Claude Console, `tls` locates the server certificate and key, and `routes` maps `echo` to the sample MCP server. The `mcp-proxy` container reads the file through a read-only mount:

```yaml
    volumes:
      - ./config/mcp-proxy.yaml:/etc/mcp-gateway/config.yaml:ro
```